# Accuracy training and its side effect in Claude 2.1

Anthropic's December 2023 account of Claude 2.1 tied both the model's accuracy on long documents and one of its weaknesses to training data.

The company stated that Claude 2.1 was trained using large amounts of feedback on the long document tasks its users find valuable, such as summarizing an S-1 length document. Real tasks performed on real documents were part of this data, and the aims were fewer mistakes and no unsupported claims. Anthropic attributed measurable gains to this training on real-world, complex retrieval tasks: incorrect answers fell by 30% compared with Claude 2.0, and the rate of mistakenly stating that a document supports a claim when it does not was 3-4x lower.

Part of the mix of data aimed at reducing inaccuracies involved not answering a question based on a document if that document does not contain enough information to justify the answer. Anthropic believed that such data, whether general or task-specific, had a further consequence. It left Claude 2.1 less likely to answer questions based on an out-of-place sentence embedded in a broader context.

The company examined this by asking Claude 2.1 about a line that was already part of Paul Graham's essay about Viaweb, and the model did not seem to show the same degree of reluctance. Anthropic drew the conclusion that Claude 2.1 was much more reluctant when a sentence seemed out of place in a longer context, and that it was then more likely to claim it could not answer from the context given. Anthropic noted that evaluations targeted at real-world long context retrieval tasks had not captured this particular cause of increased reluctance.